Mei is writing a report for her university lab that lists how each agent's tools are permitted to run. She worries that she will need separate logic for every kind of tool.

She won't, because the Anthropic Terraform provider (public beta) uses one shape for this in its `anthropic_beta_agents` data source, which lists Claude Managed Agents. A tool's `permission_policy` has three read-only nested attributes: `always_allow`, `always_ask` and `auto`. That trio appears at each of these paths:

```text
items.tools.agent_toolset_20260401.configs.write.permission_policy
items.tools.agent_toolset_20260401.default_config.permission_policy
items.tools.custom.permission_policy
items.tools.mcp_toolset.configs.permission_policy
```

So the `write` tool's configuration, the toolset's default configuration, custom tools and MCP toolset configs can all be read by looking at the same three names. Mei should handle one special case: on a custom tool the policy can be absent when none was set, which means `always_allow`.